**Model Context Protocol (MCP) and Claude Code**

The Model Context Protocol (MCP) is an open standard, released by Anthropic, that standardizes how AI models connect with external data sources and tools. Integrating MCP servers with Claude Code adds context and functionality to a software development environment. Anthropic's guide "Scaling agentic coding across your organization" adds a warning: the agentic coding ecosystem moves fast, and not all MCP server integrations meet enterprise security standards.